**Claude's assertion has only the origin of my MCP server in `resource`, and my validation rejects it. Why?**

The `resource` claim in an Enterprise Managed Auth identity assertion (the signed JWT used to auto-connect users on Claude Team and Enterprise plans) names the MCP server the access token is for. For Claude-issued assertions, Claude copies the `resource` value from that server's Protected Resource Metadata. It falls back to the origin of the server's URL in three cases: it can't fetch the metadata, the value contains a query, or the value names another server. An origin that you don't publish as a `resource` fails the Resource check at your authorization server, which explains the rejection. Look for which of the three cases applies to your metadata.